**`thread_not_found` gives no reason**

`thread_not_found` is the error code that the Claude Messages API returns, with status 404, when it can't serve a continue request on a message thread (beta, a conversation held briefly on the server). It appears at this path:

```
error.details.error_code: "thread_not_found"
```

The response does not explain the cause. Possibilities include an expired thread, a previous turn that the API didn't store, and new messages that add something the stored conversation can't take, such as the first image in a conversation that had none.